**Q: I'm about to connect our Intercom workspace to Claude Code through the Intercom plugin. I assume that means Claude Code could edit our contacts or change conversations through it, right?**

No. The Intercom plugin for Claude Code has read-only access to your Intercom workspace data. It reaches that data by connecting to Intercom's MCP server, and the connection lets it read what is in the workspace rather than modify it. The data tasks that the plugin offers fit this limit: searching conversations, looking up contacts and companies, analyzing support patterns and generating customer profiles all work by retrieving existing records. Editing a contact or altering a conversation falls outside the read-only access that the plugin has.